A team building a customer-support agent for a bike shop wants to understand why round three beat round two. Their workaround is to open two transcript files in split editor panes, keep the prompt diff in a third, and sketch the score trend by hand.

In the claude-api skill's eval hill-climbing workflow (`/claude-api hillclimb`, a loop of running a fixed eval, changing something and rerunning), the full report viewer assembles these views. The script is `shared/evals/report/build-report.mjs`, relative to the skill's base directory, and it is used when it is on disk. Run with `node` or `bun` on `.claude/hillclimb/<flow>/`, it writes a self-contained `report.html` into that flow directory. The page holds an exec-summary table, trend charts, side-by-side transcript comparison, and the per-round diffs, so the team can read both the change and the conversations it affected.